Once a quarter, the technical lead of a bakery ordering app needs to archive an old service account in the company's Anthropic organization. That Admin API endpoint rejects API keys and requires an `org:admin` OAuth token. He does not want his everyday terminal commands to run with that power.

A dedicated profile in the `ant` CLI keeps the elevated login apart from routine work:

```bash
ant profile list
ant auth login --profile admin --scope "org:admin" --base-url https://api.anthropic.com
ant profile set base_url https://api.anthropic.com --profile admin
```

The first line shows the active profile, marked `*`, so that he can return to it later. The login stores the `org:admin` access under the profile named `admin`. The last line looks redundant but matters: a profile that already exists keeps the base URL of its first login, so the address is set explicitly on the profile.